An in-house lawyer at a hardware company wonders how a first look at blocking patents will know who she is and which firm should receive the result. The `fto-triage` skill, part of the ip-legal plugin in Anthropic's claude-for-legal repository, handles this before any freedom-to-operate (FTO) triage begins. It tells Claude to read the practice profile:

```
~/.claude/plugins/config/claude-for-legal/ip-legal/CLAUDE.md
```

Claude pulls five things from that file. The role, lawyer or non-lawyer, changes the work-product header and the non-lawyer gate. Where the practice is registered and where it enforces supports a defensive-portfolio cross-check and jurisdiction defaults. The patent outside counsel in the `Outside counsel roster` is used for routing. The available integrations determine which searches can run. The last item is the decision posture on subjective legal calls; the skill never concludes "does not infringe."